Token introspection by the MCP server adds two requirements to a Keycloak realm for self-hosted Claude Managed Agents. First, the realm gets a second client, with **Client authentication** on and **Standard Token Exchange** off. Second, each of the server's client scopes gets another **Audience** mapper that has this client in **Included Client Audience**. These additions are only for MCP servers that introspect tokens.